# Glossary: response vocabulary of programmatic tool calling

These terms describe what the Claude API sends back when a model such as `claude-opus-5-6` calls a developer's tools from code. The feature needs the code execution tool at version `code_execution_20260120` or later.

**Programmatic `tool_use` block.** A request for one tool call, issued by Claude's running code. It holds the tool's `name`, the `input`, an `id` of the form `toolu_...`, and a `caller`.

**`caller`.** A two-field object on that block. Its `type` gives the code execution tool version, and its `tool_id` points to the code execution call that made the request.

```json
"caller": { "type": "code_execution_20260120", "tool_id": "srvtoolu_xyz789" }
```

**`toolu_...` ID.** The identity of one tool call. The developer copies it into `tool_use_id` on the `tool_result` that answers the call.

**`srvtoolu_...` ID.** The identity of the code execution call as a whole. It appears in `caller.tool_id`, and again as `tool_use_id` on the block that reports the end of the run.

**`code_execution_tool_result`.** The block that signals completion. It is sent after every tool call has been satisfied and the code has run to its end.

**`code_execution_result`.** The `type` of that block's `content` object, whose other fields are `stdout`, `stderr`, `return_code` and a `content` array.

**`invalid_tool_input`.** A value of `error_code` on the error form of a `code_execution_tool_result` block. It reports that the parameters passed to the code execution tool were invalid. The error arrives within the response, and the code execution tool's list of errors explains the resolution.

The field name `tool_use_id` therefore appears in both directions with different contents: `toolu_...` on the result that the developer sends, and `srvtoolu_...` on the completion block that the API returns.